**If I share my Claude plugin with a teammate, can they mess with it? And how will they even know it's there?**

They can't change anything in it. On a Team or Enterprise plan, a person you share a Claude plugin with can view it, turn it on or off, and use it, and that is the extent of their access. As for finding it, they see a notice in claude.ai saying that you shared the plugin, and it appears among their plugins. It remains in their list for as long as you keep sharing it with them.